**Glossary of terms for Claude Managed Agents scheduled deployments**

**Scheduled deployment.** An arrangement that lets a Managed Agents agent start sessions autonomously on a recurring cron schedule, so that its tasks get done on a predictable cadence. The feature is in beta under the beta header `managed-agents-2026-04-01`. It is offered, as a beta in each case, on the Claude API, Claude Platform on AWS, and Claude Models on Google Cloud (Anthropic managed).

**Deployments API.** The part of the Claude API that creates and manages deployments. It also exposes a deployment's run history for inspection.

**`schedule`.** The object that says when runs happen, spelled `Schedule` in the C# and Go SDKs. It holds a cron `expression` and a `timezone` (`Expression` and `Timezone` in C# and Go). A minute is the smallest unit that the schedule supports.

**Initial event.** The event that sets each new session to work. Every deployment needs one or more, and each is either a `user.message` or a `user.define_outcome`. When a deployment is written as a file for `ant apply`, the text beneath the frontmatter is turned into the `user.message`.

**Deployment object.** What the create call returns. Its fields include `id` (a value such as `depl_01xyz`), `status` (for example `"active"`), `paused_reason`, and `schedule`.

**`upcoming_runs_at`.** A list inside the returned `schedule` that gives the next fire times. Reading it right after creation shows whether the expression and timezone were set as intended.

**`last_run_at`.** Another field of the returned `schedule`. In a response that creates a new deployment it can appear as `null`.